Which machines do we have, where are they weak, and which fixes haven't been installed yet? A systems administrator is asked these three questions ahead of a weekend maintenance window, and her company's environment is in eSentire Atlas.

Five tools in atlasFindings, a Claude marketplace plugin for searching, investigating and acting on Atlas data, are named for these subjects. For assets there are `get_asset` and `list_assets`. For vulnerabilities there are `get_vulnerability` and `list_vulnerabilities`. For patches there is one tool, `list_missing_patches`. Assets and vulnerabilities each have a `get` and a `list` tool, while missing patches have a `list` tool alone. Querying assets across an eSentire Atlas environment is among the plugin's stated purposes, alongside investigating findings and acting on tickets. The administrator can add it from claude.com/marketplace/plugins/atlasfindings with "Add to Claude."